A recruiter is about to post an opening for a senior vice president in New York and asks the company's lawyer whether the hire needs legal attention. The lawyer checks the jurisdiction table that Anthropic's employment-legal plugin, from the claude-for-legal repository, built during its cold-start-interview setup.

That table gives each state or country with employees its own row, listing special rules and the matters to escalate automatically. The skill's New York row names three special rules: pay transparency in job postings, separate rules for NYC, and final pay on the next regular payday. Its Auto-escalate entry reads "Exec hires (pay transparency)." Going by this row, the vice president hire is escalated, and pay transparency is the reason. The plugin treats its outputs as drafts, so the lawyer reviews, verifies and decides.